An engineer at a bike-share operator gave an agent a home-built tool that unlocks a docking station. His code waits for the session to go quiet before running it, and riders are sometimes left standing at the dock.

In Managed Agents on the Claude API (beta), the session event stream announces such a call with `BetaManagedAgentsAgentCustomToolUseEvent`. When that event includes `evaluated_permission`, the client should act as soon as it arrives:

- `allow`: run the tool and send `user.custom_tool_result`
- `ask`: send `user.tool_confirmation`
- `deny`: do not run the tool

Waiting for `session.status_idle` is the mistake here. The session stays `running` while it has other work, so an idle event for this call can come much later, or never. Acting at once applies only when `evaluated_permission` is present. The server can also close a call before the client answers, for example at an interrupt.